Time spent on production setup drops when a team sets up container lifecycle management, session state storage, and observability early, according to Anthropic's forward deployed engineers, who class these three as an agent platform's supporting infrastructure. They sit beside the sandboxed environment in which the agent operates and its tools execute, which has to be designed with isolation, network access, and credential handling in mind. That environment is what their agent playbook terms the agent runtime.